Every request from a car dealership's sales chatbot begins with the same long catalogue of trims and options. A colleague suggested adding one field at the top of the request so Claude Platform handles reuse of that text by itself. The chatbot runs on Amazon Bedrock's `bedrock-runtime` endpoint.

The colleague is describing automatic prompt caching, which is switched on with the top-level `cache_control` field. That mode is not supported on `bedrock-runtime`.

Prompt caching as a feature is supported on this endpoint, in its explicit form. The developer should use explicit cache breakpoints, which are markers placed in the request by hand to show what to cache. Here that means leaving out the top-level `cache_control` field and setting a breakpoint for the catalogue, the part that stays the same across customers.